**Q: Which storage-related metrics from the Claude Office add-in identify the browser?**

Claude for M365 keeps its data in the browser storage of the webview that Office provides, and several metrics sent to Anthropic describe that storage. The browser's family is on the metrics for:

- a database that is created, opens slowly, opens without its tables, or refuses to open
- a page that stops using a database until the page reloads
- a failed operation on saved chat history

Two of these cases carry more detail. For a database that refuses to open, and for a page that stops using one, the metrics also carry the browser's major version.